**The `slack_channel` level under `sources`**

`slack_channel` is one of the settings levels listed under `sources` in the `anthropic_beta_claude_tag_slack_channel` data source of the Anthropic Terraform provider (public beta). That data source reads a Slack channel set up for Claude Tag, and `sources` gives the level each setting's value comes from. The `slack_channel` level holds one read-only string, `slack_channel_id`, which is the channel's identifier and starts with `slch_`. Two places where it appears:

```
sources.guest_policy.slack_channel.slack_channel_id
sources.instructions.slack_channel.slack_channel_id
```